Picture a Go service that sees its Claude Managed Agents (beta) session go idle, lists the session's files at once, and finds no trace of the report it expected from the agent. Timing may explain this, because outputs can need a few seconds before they show up in the file list. Waiting briefly and retrying is the right response. In the Anthropic Go SDK, the call to repeat is `client.Beta.Files.ListAutoPaging`, with `ScopeID` set to `anthropic.String(session.ID)`.